**Automatic import in a Claude Desktop migration**

Automatic import is the Enterprise Admin Console option that makes users' earlier Claude Desktop work appear under the organization. The earlier work stays on each device, and the app copies it on that same device. This migration happens once per device, at the next app start after the user signs in to the organization. Since there is only one run, the administrator should finish the console configuration before users sign in.